A customer who reports a security concern receives three assurances in the first reply: the report is being reviewed immediately, it has gone to the security team for investigation, and findings will follow within a stated period, filled in at the `[timeframe]` placeholder. The reply begins with thanks for raising the issue. A recommended `[protective action]` for the meantime is conditional and is added only when action is needed. Anthropic's customer-support plugin provides this wording as the security initial-response template in its `/ticket-triage` skill.